**Missing options in a Claude Enterprise member's tool approval menu**

A member on the "Custom" role who opens the personal approval menu for a connector tool and finds only "Needs approval" and "Blocked" has been capped at "Always ask." A grayed-out tool means the cap is "Blocked." The full list, with "Always allow," "Needs approval," "Blocked," and "Always ask" where available, shows up only when the cap is "Always allow." Claude Enterprise calls this cap the effective ceiling, and derives it from the member's role grants and the organization-wide tool policy, taking the stricter.